When a Slack member with a connected Claude account messages Claude in a one-to-one DM, that member's seat is billed. Because of this, such conversations are absent from the organization's view of Claude Tag spend by kind of work. An admin reading the Engaged, Proactive, Scheduled and Monitoring categories at `claude.ai/analytics/claude-tag` should not expect these seat-billed DMs to be reflected in the shares.